**Q:** My onboarding service on Claude Platform on AWS creates a user profile and then requests an enrollment URL for it. Will `CreateUserProfile` handle both calls?

**A:** It handles only the first. The enrollment URL route has its own IAM action, so grant `CreateUserProfileEnrollmentUrl` as well. The full mapping in the `aws-external-anthropic` namespace is:

| Route | Action |
| --- | --- |
| `POST /v1/user_profiles` | `CreateUserProfile` |
| `GET /v1/user_profiles` | `ListUserProfiles` |
| `GET /v1/user_profiles/{id}` | `GetUserProfile` |
| `POST /v1/user_profiles/{id}` | `UpdateUserProfile` |
| `DELETE /v1/user_profiles/{id}` | `DeleteUserProfile` |
| `POST /v1/user_profiles/{id}/enrollment_url` | `CreateUserProfileEnrollmentUrl` |

A `POST` to an existing profile's ID is an update and needs `UpdateUserProfile`. CloudTrail classifies all six as Data events, meaning data-plane operations.